**Code w/ Claude 2026 Tokyo: just talks, or other formats too? Anything need booking?**

There was more than talks, and office hours had to be booked. The talks at Code w/ Claude 2026 Tokyo were split between two tracks, the Founder stage and the Builder stage. The agenda also listed a workshop, "Tool, skill, or subagent? Decomposing an agent that outgrew its prompt," with Karan Sampath of Anthropic, from 14:00 to 14:45 Japan Standard Time. Demos and office hours both ran all day, with different rules for joining. Attendees could drop by a demo between sessions, whereas a place at office hours meant signing up in advance.